**Keeping valuation decisions in the analyst's hands**

Telling Claude simply to produce a complete valuation of Netflix hands it too many decisions, and the result may not match requirements or may use inappropriate assumptions. The analyst regains control by naming the ticker (NFLX) and the method (DCF, discounted cash flow), asking Claude to list the needed data, the planned calculations and the assumptions, and requiring a chance to review before Claude continues. A request built this way is a plan-first prompt.